**Q: Our IT standard is that background processes start through our own launcher. Does that mean I have to turn off background agents in Claude Code completely?**

Turning them off is one of two choices in Claude Code managed settings. The `disableAgentView` key disables agent view, which shuts off `claude agents`, `--bg`, `/background`, and the on-demand supervisor.

The alternative suits your case better. With `processWrapper`, you configure a required corporate launcher, and Claude Code prefixes the background-agent supervisor, its workers, and the other covered background processes with it. Use that key instead of turning agent view off when you want developers to keep the feature while those processes go through your launcher.